# Design note: what `confirm` cannot see in a browser agent

An agent that uses the beta browser toolset in Anthropic's Python or TypeScript SDK can pass a `confirm` callable, which approves or refuses each call before it runs. A common design asks a person about two members (toolset actions), `javascript_exec` and `file_upload`, and approves the rest. Four gaps remain in that design, and most of them call for a control beyond the basic callable.

**Timing.** What gets approved is the page as the last state report described it. Nothing freezes the page between that report and the call, so the action may land on changed content.

**Consequences hidden behind plain members.** Placing an order, sending a message, and accepting terms arrive as `left_click`, `type`, and similar calls. A member name therefore doesn't reveal them. If a person must sign off on such actions, the callable has to ask about those everyday members as well.

**Script through navigation.** Leaving `javascript_exec` off doesn't close every path to script. When `navigate` receives a `javascript:` URL, the code runs in the current page. The callable sees the member name `navigate`, and the two-member design approves it. Refusing these URLs is the driver's job, the driver being your code that operates the browser. A URL policy that rejects the `javascript:` scheme stops the call ahead of `confirm`.

**Where a script sends data.** A script can transmit the page's content to any address within the browser's reach. For that reason `javascript_exec` stays disabled until egress rules, meaning network limits on outbound connections, restrict the browser to the hosts that the task needs.